**Can I fire a second message while the agent is still busy?**

*My loop reads a self-hosted Claude Managed Agents session's event stream and quits when the turn ends. I figured timing doesn't matter as long as the stream is open before I send. True?*

Timing does matter for that kind of loop. It stops reading when a turn ends, and the turn that ends may be an earlier one. If the agent is still working on a previous message, such as the first message sent when the session was created, the end of that turn can stop your loop before the reply to the new message arrives.

Wait until the session is idle, and then run your code. To check the status, look at the session in your server's console or run `ant beta:sessions connect` with the session's ID.